**Does the Zoom plugin for Claude have anything on building a Contact Center app for iPhone? I'm new to it and don't know where to look.**

It does. The partner-built Zoom plugin in Anthropic's knowledge-work-plugins GitHub repository has a contact-center skill, and that skill includes an example file titled "iOS Service Patterns" at `partner-built/zoom-plugin/skills/contact-center/ios/examples/service-patterns.md`. The file is a set of short Swift snippets for the Zoom Contact Center iOS SDK. It has five patterns: context setup, chat, video, scheduled callback, and rejoining a video session. The Zoom plugin as a whole is a Claude plugin for planning, building and debugging Zoom integrations, and this file is where its Swift examples for those five Contact Center tasks sit.